An organization can let its own identity provider vouch for each person to a remote MCP server, removing the Connect step in Claude Desktop on 3P. People press Connect only when the provider is unable to confirm them. Three values come from the connector's service and go into the `managedMcpServers` entry: a `clientId`, a single `authorizationServer`, and an API `scope`. The boolean that enables the behavior is `oauth.enterpriseManaged`.